**`_meta.ui.csp.resourceDomains` and public font CDNs**

`_meta.ui.csp.resourceDomains` is the allowlist of origins on an MCP App's UI resource, and it is where `https://assets.claude.ai` goes so that Claude's own fonts can load. Public CDNs that host third-party fonts are better left out of it. Each listed origin is also added to `script-src` and `style-src`, so the list is meant for origins trusted to serve executable code. When a widget needs a third-party font, prefer bundling that font into the widget.